A product manager receives an automated summary of chatbot conversations, finds the first edition too general, and wonders whether to drop it. An example from the Epilepsy Foundation shows how regular feedback can shape such a report. David-Alexandre Jost, its Chief Technology and Innovations Officer, used Claude Opus to write a weekly report on conversations in Sage, the Foundation's Claude-powered epilepsy assistant. When he spoke with Anthropic, he had been running it for about six weeks, and he said it got better each time. He credited this partly to the feedback he gave every week on which conversations to focus on. The report surfaced two kinds of conversation: those worth sharing with the team because they were a great story, and those pointing to a problem on the prompt side where a guardrail needed tightening.